**Built-in Skills: `xlsx`, `pptx`, `pdf` and `docx`**

`xlsx`, `pptx`, `pdf` and `docx` are the four built-in Skills listed in the CLAUDE.md of the Skills cookbook in anthropics/claude-cookbooks. The `xlsx` Skill handles Excel workbooks with formulas and charts, `pptx` handles PowerPoint presentations, `pdf` handles PDF documents, and `docx` handles Word documents. A developer uses one of these pre-built Agent Skills by referencing its `skill_id`. Developers can also create their own Skills and upload them through the Skills API.